Words that arrive in one tool's output, such as a fetched page, can sway the server's decision about a subsequent tool call on Claude Managed Agents (beta). This happens when the server is the one evaluating calls, because earlier tool results are among the things it can read. Surround that setup with a budget, an alert for sessions that go idle, limited networking and a key granted only narrow permissions. The permission policy in question is `auto`.